A food bank's lone IT developer has time to read only a few plugins closely each month and wants a quick way to rank them by how much they touch volunteers' machines.

Each plugin version in the Plugins API (Claude Enterprise organizations only) carries `reach`, a single value that summarizes how far it reaches on members' machines and beyond. The checks run in order. A version that declares an MCP server, a CLI, or something that counts as one is `remote`, whatever else it declares. Failing that, it is `privileged` when it meets a condition such as declaring a hook or a monitor, or when the server could not rule one out. What remains is `contained`: typically only skills, commands, and agents, with no file meeting a privileged condition. `reach` can also be `null`, meaning unclassified.